**Q: I keep seeing "Cowork Workshop: Foundations" mentioned. What is it, and how much time would it take?**

It is an on-demand webinar from Anthropic's Cowork team, and it runs for one hour. The session is a hands-on introduction to Cowork, which Anthropic describes as the mode of Claude that goes beyond chat to delegate real, multi-step work. Within that hour, the workshop goes from setup to a finished deliverable, shows how to teach Claude the way your team works, and walks through the tools that let Cowork gather context from your existing tools, your browser, and your documents. The featured speakers are Amelia Pedone, who works in Customer Success at Anthropic, and Matt Piccolella, who works in Product at Anthropic.